**A second request before the first tool has answered**

The release note is due, and the deploy you asked for hasn't finished. A client can ask for the draft right then, in the same session. It begins the deploy as soon as the tool call's event shows up, sends its request for the note while the work continues in the background, and delivers the deploy's result later, when there is one. In Claude Managed Agents (beta), the feature behind this is async tools, and a Python tutorial client follows exactly that sequence with a custom tool named `deploy`.